**What's "deflection rate," and why is it on the scorecard for our Claude ticket routing project?**

Self-service deflection rate is the percentage of potential tickets that get resolved through self-service options before they enter the routing system. It describes what happens ahead of the router: a higher rate indicates effective pre-routing triage.

Aim for a rate of 20–30 percent. Top performers achieve 40 percent or higher. As an illustration, if 250 of 1,000 potential tickets are resolved through self-service, the rate is 25 percent, which falls within the target range. The criterion can be useful whether Claude or a non-LLM system routes the remaining tickets.